One Claude API integration built on Workload Identity Federation (WIF) can cover four AWS compute services: Lambda, EC2, ECS, and EKS. The reason is that the identity token is requested with whatever AWS credentials the workload already has. What comes back is an OIDC token carrying an AWS signature and stating which IAM identity made the request. The AWS STS operation that issues it is `GetWebIdentityToken`.